The documented example for `anthropic_beta_deployment` in the Anthropic Terraform provider is written with nested attributes. `agent` contains an inner `agent` object, each text block contains an inner `text` object, and `schedule` contains a `cron` object. The IDs, name and prompt are sample values.

```terraform
resource "anthropic_beta_deployment" "example_beta_deployment" {
  agent          = { agent = { id = "agent_011CZkYpogX7uDKUyvBTophP" } }
  environment_id = "env_011CZkZ9X2dpNyB7HsEFoRfW"
  initial_events = [
    {
      user_message = {
        content = [
          {
            text = { text = "Compile yesterday's orders into report.md." }
          },
        ]
      }
    },
  ]
  name = "Daily order report"
  schedule = {
    cron = {
      expression = "0 9 * * 1-5"
      timezone   = "America/Los_Angeles"
    }
  }
}
```